**How to separate retryable from permanent Claude API failures in C#**

1. **Learn the class names.** Every exception in the Anthropic C# SDK carries an `Anthropic` prefix. The 4xx classes are `AnthropicBadRequestException` (400), `AnthropicUnauthorizedException` (401), `AnthropicForbiddenException` (403), `AnthropicNotFoundException` (404), `AnthropicUnprocessableEntityException` (422) and `AnthropicRateLimitException` (429). Statuses of 500 and above raise `Anthropic5xxException`, and network failures raise `AnthropicIOException`. The base class is `AnthropicApiException`.

2. **Sort them into categories.** A 429, a status of 500 or higher and a network error are retryable, apart from a 429 caused by a monthly spend cap. Other 4xx responses are not retryable.

3. **Start from the standard chain.** It catches `AnthropicNotFoundException`, then `AnthropicRateLimitException`, then `AnthropicApiException`. Java has the parallel chain `NotFoundException`, `RateLimitException`, `AnthropicServiceException`.

4. **Add a clause for each category you handle differently.** All 4xx C# exceptions also inherit from `Anthropic4xxException`, which can gather the non-retryable cases.

```csharp
try
{
    // Claude API request
}
catch (AnthropicNotFoundException) { /* 404 */ }
catch (AnthropicRateLimitException) { /* 429: back off */ }
catch (Anthropic4xxException) { /* remaining 4xx: do not retry */ }
catch (Anthropic5xxException) { /* >=500: retryable */ }
catch (AnthropicIOException) { /* network: retryable */ }
catch (AnthropicApiException) { /* anything else */ }
```

5. **Verify the order.** Clauses run from the most specific subclass to the base. Because 429 is itself a 4xx status, the rate-limit clause belongs above `Anthropic4xxException`. Collapsing the whole list into one broad catch would discard the per-status information that the SDK supplies.